`investigation-add`, a skill of the employment-legal (Employment Counsel) plugin in Anthropic's anthropics/claude-for-legal repository, does three things with the data it receives for an open investigation. It processes document batches against the documented pull criteria. It surfaces the items that are significant. It also logs everything that was reviewed, so that coverage of the material can be verified.